# Decision guide: will Claude Code 2.1.349 ask you first?

Claude Code 2.1.349 (December 16, 2026) added some prompts and removed others. Auto mode and bypass mode, named below, are permission modes that determine when Claude asks before acting.

| Situation | What the release did | What you can do |
|---|---|---|
| You trust only a folder inside a repository, and Claude runs `git status`, `git diff` or `git log` | Claude began asking first, except in auto mode | Trust the repository's top folder, or use `--add-dir ~` if the top folder is your home |
| Auto mode on Windows with `git` from Cygwin or MSYS2 | Auto mode assumed you had uncommitted work | Put Git for Windows first on `PATH` so it can check |
| Auto mode blocks a command inside a subagent | With a direct connection to Anthropic, it asked you once the subagent had finished | Answer the question when it arrives |
| Claude in Chrome, enabled by default in VS Code | It followed the session's permission mode, so auto and bypass stopped asking before browser actions | Choose the mode with browser actions in mind |
| An MCP server or claude.ai connector asks for authentication during a tool call | A sign-in prompt appeared | Sign in |

Most rows apply only under a stated condition. The `git` prompt depends on which folder you trust, the uncommitted-work assumption on where Windows finds `git`, and the subagent question on connecting to Anthropic directly. A subagent here means a helper agent running within your session, and MCP is the open standard through which servers offer tools to Claude.